Running several Claude Code sessions at once means opening separate terminals if you use the CLI, or using sidebar tabs if you work in the Code tab of Claude Desktop. When one of those sessions should be isolated, Desktop lets you run it in its own worktree. The CLI reaches the same goal of session isolation through a flag, `--worktree`.